**Q: I'm writing typed models for Compliance API settings updates. What values can `claude_meetings_reply_limit_members` take, and how should I read a null previous value?**

Model both `current_value` and `previous_value` as optional fields holding `"members_choose"`, `"never_post"`, `"require_review"`, `"unspecified"` or null. A null `previous_value` means the setting had not been set for the organization, so members chose.

This update records a change to the Claude Meetings limit on how replies from members' connectors post in meetings with only members and trusted guests (outside people whom a member trusts). It appears in the `updates` array of a `ClaudeOrganizationSettingsUpdated` activity returned by the Claude Compliance API's `GET /v1/compliance/activities`.

```json
{
  "type": "claude_meetings_reply_limit_members",
  "previous_value": null,
  "current_value": "require_review"
}
```

Here the limit had been unset, and it became `"require_review"`.